Jun, a product developer at a consulting firm, wants his Windows meeting app to use Zoom's built-in assistant for summaries. He sees two similarly named helpers and doesn't know which to pick.

The navigation guide in the partner-built Zoom plugin (Anthropic's knowledge-work-plugins repository) settles it. In the Zoom Windows Meeting SDK's tree of singletons, AI Companion features sit in `IMeetingAICompanionController` under `IMeetingService`, obtained with `GetMeetingAICompanionController()`. It has three Level 3 helpers: `IMeetingAICompanionSmartSummaryHelper`, `IMeetingAICompanionQueryHelper` and `IMeetingSmartSummaryHelper`.

The guide tags `IMeetingSmartSummaryHelper` as `[LEAF - DEPRECATED]`, while the other two are plain leaves, meaning end points with nothing beneath them. Of the two summary helpers Jun was comparing, `IMeetingAICompanionSmartSummaryHelper` is the one not marked deprecated.